**Deciding which members' own skills and plugins Claude scans**

An administrator on Claude's Enterprise plan may want the security scan to cover the personal uploads of particular groups of members. Organizations that use custom roles can make that choice role by role. For each role whose members should have the skills and plugins they upload or edit for themselves scanned for misuse, switch on the role's **Skill and plugin security scanning** capability. The selection concerns members' own uploads and edits; skills and plugins added to the organization's library are scanned whoever adds them, as long as scanning is on for the organization.